A Claude Team member who still sees separate Skills, Connectors, and Plugins tabs on or shortly after November 30, 2026 may simply be waiting on a gradual rollout that starts that day. Enterprise organizations come after Team in the following weeks, with the change switched on by default. Individuals on Free, Pro, Max, or Ultra have nothing to wait for. What all of these plans are moving to is the unified Plugins page, offered both on the web and in Claude Desktop.